A protein chemist named Tobias has gaps in his day while gels run and samples incubate, rarely more than ten minutes at a stretch. He has abandoned several online courses because they asked him to sit through long sessions, and he learns better by doing than by watching.

AI Fluency for Scientists (beta), a course on Claude Academy, suits that pattern. Each lesson takes 2 to 7 minutes, so even the longest fits inside one of his waits. Most of the lessons are hands-on exercises in Claude, which means Tobias spends the time trying things himself. The lesson "Try speaking out loud", for example, takes 5 minutes and has him talk through a problem from his own work.